A retention analyst at an insurance software vendor has hundreds of notes about shaky contracts and wonders how to sort them so that a busy executive can act. He looks for a format that another company actually uses.

Asana's customer experience organization built an AI teammate, Asana's term for its AI agents, called At-Risk Renewal. As reported in Anthropic's September 29, 2026 article on Asana, it reads every at-risk renewal task across the global portfolio, including each customer success manager's updates, status notes and comments. From these it generates a structured daily digest organized into three buckets:

- Positive momentum
- Negative momentum
- Recommended follow-ups

The agent was built because the earlier briefing, produced weekly by Chief Customer Officer Josh Abdulla, could not stay current across thousands of customers without a dedicated person doing tedious synthesis.